# Troubleshooting: Citing SEP-932 as If It Described MCP Today

**Symptom.** An internal briefing on the Model Context Protocol (MCP) quotes SEP-932, "Model Context Protocol Governance", in the present tense and treats it as the current word on who leads the project and what the protocol requires.

**Cause.** SEP-932 is a Process-type Specification Enhancement Proposal created on 2025-07-08. Having reached Final status, it is preserved as a historical record of the design as accepted. Changes made after finalization do not appear in it.

**Fix.** Date each claim and attribute it to the proposal. For authoritative requirements, consult the current MCP specification and its changelog.

*Before:* "The MCP Lead Maintainers are Justin Spahr-Summers and David Soria Parra."

*After:* "SEP-932 (2025-07-08) named Justin Spahr-Summers and David Soria Parra as Lead Maintainers."

Statements about the role's powers need the same treatment. As SEP-932 defined them, Lead Maintainers can veto any decision, appoint and remove Core Maintainers (the group responsible for protocol evolution and project direction), and hold admin access to all infrastructure.

**Related mix-ups to check**

- *Numbers.* The proposal is SEP 932, while its pull request is #931.
- *People.* David Soria Parra is the author, and the proposal lists no sponsor.
- *Implementation.* The reference implementation in PR #931 consisted of two documentation files, one holding the full governance documentation and the other holding the SEP process guidelines.